Before any markup can be proposed, the PDF has to be showing in the viewer, and the way Claude is to get it there depends on whether it is already open. A document that is not yet open calls for the `display_pdf` tool. For one that is open, Claude's instruction is to reuse its existing `viewUUID`. The PDF Viewer plugin in anthropics/knowledge-work-plugins defines this as the Open step of its `/pdf-viewer:annotate` command.